**When a Console-generated environment key is the wrong credential**

Moving a self-hosted sandbox setup from the Claude API to a cloud platform changes two credentials. The worker stops using the environment key from the Claude Console, because such keys don't work there. Your own machine, where you create sessions and read queue stats, stops using a Claude API key. Each switches to the cloud platform's credentials. This applies to Claude Managed Agents (beta) on Claude Platform on AWS and on Claude Models on Google Cloud (Anthropic managed).